**Q: Got audio.pcm and video.yuv out of Zoom raw recording. One ffmpeg command can merge them into an MP4, yes?**

Yes, by giving `ffmpeg` both files as inputs. The Raw Recording guide in the Zoom plugin, a partner-built plugin in Anthropic's knowledge-work-plugins repository, describes the video as `rawvideo` in `yuv420p` and the PCM audio with `-f s16le -ar 32000 -ac 1`. It then finishes with `-c:v libx264 -c:a aac -shortest output.mp4`. The same audio flags let `ffplay` play the PCM file by itself:

```bash
# Play raw PCM audio
ffplay -f s16le -ar 32000 -ac 1 audio.pcm

# Combine video + audio
ffmpeg -video_size 640x360 -pixel_format yuv420p -f rawvideo -i video.yuv \
       -f s16le -ar 32000 -ac 1 -i audio.pcm \
       -c:v libx264 -c:a aac -shortest output.mp4
```